**Letting department staff review usage without admin rights**

Spreading usage review across departments eases the admin burden and involves people with business context. Claude Enterprise supports this without making anyone an Owner or Admin: a custom role granting Analytics (Can view), plus Billing (Can view) if the Usage page is needed, goes to a small group of usage reviewers. Two cautions apply. The reviewers' role must be Custom for the permissions to work, and Analytics view access shows the whole organization. Smart reports scoped to their own groups offer a view of just their team. A reviewer set up this way is called a group owner.